**Who is responsible for what in a browser or desktop agent?**

*Scoping a project. Which pieces are mine, and which does Anthropic's SDK handle?*

Your piece is the driver. In the browser and computer toolsets of the Python and TypeScript SDKs, both in beta, the driver is the component that operates the browser or the desktop, and the developer supplies it. It can come from a provider, or you can write it. The agentic loop doesn't have to be yours, because the SDK's tool runner can run it for you. The tool runner is `client.beta.messages.tool_runner` in Python and `client.beta.messages.toolRunner` in TypeScript.